Legal, Finance and Product each answer a distinct part of the Enterprise Frontier Safeguards (beta) application. Legal gives the legal name and addresses, the registration country, number and date, and the majority owner with any record of ownership. Finance gives at least one publicly available figure and its source, chosen from revenue, valuation, funding raised or number of employees. Product says whether people outside the company use a product built on Claude and whether they can prompt the model, and adds a link with a short description. Public bodies and universities can skip some of these items.